An Agent Skill can misfire in two directions. With an overly broad description it triggers when it shouldn't, and with an overly narrow one it never fires at all. According to Anthropic, getting this wording precise becomes critical as the number of skills grows. One remedy is to check the existing description against sample prompts and propose edits that reduce false positives and false negatives together, which is what skill-creator's description tuning does.